**grtwo-docs (Claude marketplace plugin)**

grtwo-docs is a plugin listed in the Claude marketplace on claude.com. According to its listing, it lets users publish shareable documents directly from Claude and manage them there too. The work happens inside the chat, so a user publishes a document without leaving the conversation. The listing offers an "Add to Claude" link for the plugin and describes the outcome of publishing as a shareable link.